**I've got an `IBOMeeting` pointer for a breakout room in the Zoom Windows Meeting SDK. I assume the same object gives me the names of the people in it?**

No, the names come from a different object. `IBOMeeting`, which represents one breakout room, gives the room's own name through `GetBOName()`, its user IDs through `GetBOUserList()`, and a user's `BO_USER_STATUS` through `GetBOUserStatus(userId)`. To turn an ID into a user's name, you call `GetBOUserName(userId)` on `IBOData`, the Data role interface. Below, `room` is the `IBOMeeting*` and `data` is the `IBOData*`:

```cpp
IList<const zchar_t*>* users = room->GetBOUserList();
if (users) {
    for (int j = 0; j < users->GetCount(); j++) {
        const zchar_t* userId = users->GetItem(j);
        BO_USER_STATUS status = room->GetBOUserStatus(userId);
        std::wcout << L"    - " << data->GetBOUserName(userId)
                   << L" (status: " << status << L")" << std::endl;
    }
}
```